**Q: Quick check: a StockPilot notification should take two calls at most?**

Yes. The notify-templates skill in the StockPilot workshop (anthropics/cwc-workshops) describes the whole job as two steps. One read fetches the data the message needs, and it is skipped if Claude already has that data. One append then writes the filled template to the outbox file, `/mnt/user/sinks/outbox.jsonl`. The skill's rule of thumb reads: "If you're making more than two calls to send a notification, you've over-engineered it." When the figures are already at hand, a low-stock alert therefore needs only the append.